**Sorting student answers after the final question of a lesson**

After students answer the one closing item of an English language arts lesson, their responses are divided three ways. The categories run from students who showed the skill, through those who are close, to those who have to be taught it again, under the labels Got it, Almost there and Needs re-teaching. Anthropic's `k12-lesson-plan-creation` skill specifies this three-bucket sort as part of the exit ticket guidance in its ELA reference.